`AnthropicAws` is the client that TypeScript code constructs to use Claude Platform on AWS, which Anthropic operates through AWS infrastructure. It is the default import of the `@anthropic-ai/aws-sdk` package:

```
npm install @anthropic-ai/aws-sdk
```

```typescript
import AnthropicAws from "@anthropic-ai/aws-sdk";

const client = new AnthropicAws();
```

An AWS region (`AWS_REGION`) and a workspace ID (`ANTHROPIC_AWS_WORKSPACE_ID`) must be available, through constructor arguments or the environment, because neither value has a fallback.